# Questions and answers: what the Activity Feed shows about plugins and connectors

The Activity Feed is the Compliance API's record of events in an organization. These answers concern Claude Enterprise and two parts of the Admin API: the Plugins API and the Connectors API. The Connectors API is in beta and is not available when HIPAA readiness is enabled.

**Which scope lets me read the feed?**
Either `read:compliance_activities` or `read:org_audit`.

**Do plugin reads show up?**
Only one kind can. Downloading a plugin's files from a member's personal marketplace is recordable as `claude_plugin_archive_accessed`. The other Plugins API reads are not recorded.

**Do connector reads show up?**
No. Reading through the Connectors API produces no activity.

**My script repeated a write and the feed shows nothing new. Why?**
Connector request and block writes that change nothing are not recorded. Writes that do change something are logged in the key's organization, and the key appears as an `api_actor`.

**Could that actor be my Compliance Access Key?**
Not for these writes. Approving or denying requests and setting or removing blocks are beyond a Compliance Access Key. They require an Enterprise Admin API key that has the write scope for connector requests.

**Can the feed tell me which connector a member asked for?**
The `admin_request_created` activity cannot. It is recorded when a member makes the request in claude.ai, shows the member as actor and `enable_connector` as `request_type`, and omits the connector.

**An owner approved a request, yet I see no `admin_connector_request_resolved` activity. Is something missing?**
Look for `mcp_server_created`. An owner approves by adding the connector in claude.ai, and that normally records this activity alone. The same activity is recorded when a key's approval adds the connector.